**Q: In the Zoom plugin's webhook sample, the list of meetings being watched lives only in memory, right? So it isn't what I'd ship as is?**

That's right on both counts. The webhook example in the Zoom plugin (anthropics/knowledge-work-plugins) remembers the meetings it cares about in an in-memory JavaScript Set named `trackedMeetings`. A comment in the code says to use Redis or a database in production.

```javascript
// Track which meetings we care about (use Redis/DB in production)
const trackedMeetings = new Set();
```

A meeting enters the Set when it is fetched through the `GET /api/meetings/:meetingId` route. The ID is converted to a string as it is added:

```javascript
trackedMeetings.add(String(meeting.id));
```